**I run IT. If anyone can build agents in Gumloop, what do I actually get to restrict?**

Gumloop's Claude Marketplace listing gives IT control over four things on the AI agent platform: which models agents use, what data they can access, what actions they can take and how much they can spend. Under the heading "Stay in control," the listing states the scope a second way: "Control access, approved tools, models, data movement, and spend across the company." So while anyone at the company can build and use agents, the limits on models, tools, data, actions and spending are controlled company-wide.